`"enabled": false` is what the status page shows, yet warehouse staff at a bicycle parts distributor still get replies from Claude in their returns channel. The developer built the page on the Claude Tag API (beta, Claude Enterprise organizations only) and reads each channel with `include_inherited` set to `true`. The response credits the value to the warehouse workspace:

```json
"enabled": {
  "type": "slack_workspace",
  "slack_workspace_id": "slws_011CZkZnWa7xPc3uJfZe5LgT"
}
```

That entry in `sources` explains only one side. The returns channel is shared with the sales workspace in the same Slack Enterprise Grid, and in a shared channel Claude can be on because it's turned on for the same channel under another workspace.

The developer's next move is to check how the channel is set under the sales workspace. In shared channels Claude might also use only the Slack defaults, the organization-wide values in claude.ai, whatever the API returns.